Next week a commercial cleaning salesperson will drive through two towns where she has a few booked meetings and many empty hours. She would like to fill those hours with new prospects nearby, but arranging times by email takes days of replies.

Badger Maps offers Automated Scheduling Emails for this, a Badger AI feature described in the Badger Maps (Standard) listing in the Claude marketplace. Badger AI is the AI layer of the Badger Maps field sales platform. According to Badger Maps, the work starts before the rep leaves for the field: Badger AI analyzes the rep's routes and sends targeted email blasts to prospects in the areas being visited. The claimed result is that by the time the rep is on the road, meetings are already being set up around the existing schedule. Badger Maps headlines the feature as "Scheduling, without the back and forth."